Ingrid is the Primary Owner of a marketing agency's Claude Team plan. Her office manager mentions that Claude has been making QuickBooks edits without checking first, and Ingrid wants to know why and what she can restrict.

In Intuit QuickBooks in Claude, the QuickBooks plugin, several choices let Claude change QuickBooks without asking each time: selecting "Always allow," selecting "Allow for all scheduled runs," or using Auto or Skip mode. Approving a rule that adds transactions automatically has a similar effect, because future matches are added without a prompt. "Always allow" deserves particular care, since it is also offered for actions that send or delete items. On Team and Enterprise plans, Owners and Primary Owners can limit it, so Ingrid has that control. When Claude asks for approval is set per tool in connector settings, and changes are logged.